**Backfilling a policy column for archived Claude Managed Agents events (Python)**

Suppose an analytics table needs a "policy" value for every tool call ever recorded in Claude Managed Agents sessions. On recent tool-use events, the value is `evaluation.type`, the name of the permission policy that produced the outcome. The archive, however, also holds events with no `evaluation` object, and these come from two situations.

1. The event was recorded before the field existed. Derive the policy from the top-level `evaluated_permission` string: read `"allow"` as `always_allow` and `"ask"` as `always_ask`. This is the same pairing that current events state explicitly, where `{"type": "always_allow"}` marks a call that ran and `{"type": "always_ask"}` marks one paused for approval.
2. The agent named a tool that was not enabled in the session. The server denied it with `evaluated_permission: "deny"` and evaluated no policy, so there is no policy name to record.

```python
LEGACY = {"allow": "always_allow", "ask": "always_ask"}

def policy_row(event: dict) -> dict:
    outcome = event.get("evaluated_permission")
    evaluation = event.get("evaluation")
    if evaluation is None:
        return {"policy": LEGACY.get(outcome), "reason": None}
    nested = evaluation.get("evaluated_permission") or {}
    return {"policy": evaluation.get("type"), "reason": nested.get("reason_code")}
```

A denial without `evaluation` yields `None` for the policy. The function copies `evaluation.type` and `reason_code` through as raw strings and does not check them against a closed list, because a client should tolerate values that it does not recognize. The reason belongs in audit records and in branching logic. If the table later feeds a screen for end users, the code is not text to display there.